**How to run the propose-detectors workflow in the anthropics/healthcare fraud-detection skill**

These are the instructions that PROPOSE-DETECTORS.md, part of the fraud-detection skill in Anthropic's anthropics/healthcare repository, gives Claude for generating proposals for new claim-screening patterns.

**1. Confirm the prerequisite.** Step 5 of the skill's SKILL.md must be finished, so that `$FRAUD_OUT_DIR/referrals.final.json` exists.

**2. Call the Workflow tool** with this script path and these arguments:

```
scriptPath: ${CLAUDE_PLUGIN_ROOT}/skills/fraud-detection/workflows/propose-detectors.js
args: { corpusDb, quarter, lob, pluginRoot, dataRoot, outDir: $FRAUD_OUT_DIR }
```

**3. Save and show the result.** Whatever the workflow returns goes into `$FRAUD_OUT_DIR/proposed-detectors.md`, and Claude surfaces that to the user.

**4. Read the two kinds of entry.** A deterministic proposal is a candidate new rule-based detector alongside the existing 22 (D1-D22). Its entry holds eight items:

- the id, which is the next free dNN
- the scheme name
- the SQL predicate
- the citation
- the exposure formula
- the result of the false-positive sweep
- a stub `dNN-*.js` body
- an explanation of why D1-D22 don't cover the pattern

An adjudicate-time check is guidance for a pattern that needs judgment, and its entry is shorter. It states the pattern, names the existing detector that the check sharpens (D2, D4, D7 or D13), and supplies the check text to be written to `checks/<slug>.md`.